Claude Code's `opus` alias went through several targets before Opus 5.5. In versions before v2.1.154, it resolved to Opus 4.7 on Claude Platform on AWS and to Opus 4.6 on Amazon Bedrock and Google Cloud's Agent Platform. It changed to Opus 4.8 on the Anthropic API in v2.1.154, then to Opus 4.8 on Claude Platform on AWS, Amazon Bedrock, and Agent Platform in v2.1.207. In v2.1.219 it changed to Opus 5 on all four providers.